A support engineer keeps hearing that "the integration dropped" in Claude Code, yet the telemetry she receives shows connection failures with no server name and no error text.

She is looking at the `mcp_server_connection` event, which records when an MCP server connects, disconnects, or fails to connect. With the OpenTelemetry logs exporter on and `OTEL_LOG_TOOL_DETAILS=1` set, the event includes `server_name`, `transport_type`, `server_scope`, and error detail, which is what she needs for troubleshooting.

Without that variable, Claude Code omits `server_name` and the error message. It still keeps `is_plugin`, `plugin_id_hash`, and `plugin.name`, so servers provided by plugins can be told apart even without detailed logging. In that mode, plugin names that aren't Anthropic's are replaced with the literal `"third-party"`.